Giving Claude access to a health-check host from Claude Tag, and capturing the new rule's ID, takes one Python SDK call in the beta Claude Tag API (Claude Enterprise organizations only). Be aware that a hosts-only rule covers port 443 with `GET`, `HEAD`, and `OPTIONS` alone, so it can narrow what the environment, Claude's sandbox, permitted before. The method is `domains.create`, which adds an allow domain entry to the Bundle named by its `capp_` ID:

```python
client = anthropic.Anthropic()

domain = client.beta.organization.claude_tag.bundles.domains.create(
    "capp_011CZkZjLP1cWxj5EtMmdgbq",
    match={"hosts": ["health.example.com"]},
    action={"type": "allow"},
)

print(domain.id)
```